How does this end? A toy company's engineering manager, whose team runs a design-brief assistant on Claude Platform, has approval from Anthropic and assumes that the remaining screens lead to a single accept button.

Setup after an approved Enterprise Frontier Safeguards (EFS) application has two possible endings. EFS is in beta.

- **Accept the EFS terms.** On Claude Platform this is the route to EFS or Enterprise Data Controls, and the company can't undo it itself.
- **Finish without the terms.** This yields only the data retention exemption, under which eligible internal use organizations that already have Legacy zero data retention can use supported Covered Models (models that require data retention) under it.

On Claude Platform the manager decides which one the company wants before starting. She then follows the prompts in the Verification Portal, Anthropic's site for applying to programs, stops when the terms appear, and takes the chosen route.